**Q: Someone on my team swears cache reads on Mythos are only 2.5% of input. Our Claude Mythos 5 estimate uses 10%. Who's right?**

For Claude Mythos 5, you are. A prompt caching read on that model costs 10% of the base input price, which is $1 per million tokens against $10 input. Your teammate's number belongs to later versions, because the rate differs by model:

- **2.5%:** Claude Mythos 5.2, Claude Mythos 5.1, Claude Fable 5.2, Claude Fable 5.1
- **5%:** Claude Opus 5.6, Claude Opus 5.5, Claude Sonnet 5.6, Claude Sonnet 5.5
- **10%:** Claude Mythos 5

Each percentage applies to that model's own base input price. If you later migrate from Claude Mythos 5 to Claude Mythos 5.2, update the estimate to 2.5%.